Claude Motion offers two ways to edit an animation. One is to ask Claude for changes in the chat, with requests such as "Slow down the second scene" or "Change the Q3 number to 18%." The other is to adjust the animation yourself, directly in the editor. Claude Motion, which makes short animations from a user's content, is in beta on Team and Enterprise plans.